An escape room company's update script checks that downloads are signed but never how they were built. Its developer wants both checks for Claude's link to the booking calendar.

For an MCP tunnel release in Claude Enterprise, cosign 3 or later verifies signature and provenance for each artifact, referenced by digest. The digests that replace the placeholders come from the MCP tunnel releases page.

```bash
(
  set -- \
    --certificate-identity-regexp '^https://github\.com/anthropics/(mcp-gateway|tunnel)/\.github/workflows/publish\.yml@refs/heads/main$' \
    --certificate-oidc-issuer https://token.actions.githubusercontent.com
  for REF in \
    us-docker.pkg.dev/anthropic-public-registry/charts/tunnel@<chart-digest> \
    us-docker.pkg.dev/anthropic-public-registry/images/tunnel-gateway@<gateway-digest> \
    us-docker.pkg.dev/anthropic-public-registry/images/tunnel-client@<client-digest>
  do
    cosign verify "$@" "$REF" > /dev/null &&
      cosign verify-attestation --type slsaprovenance1 "$@" "$REF" > /dev/null &&
      echo "Verified $REF" || exit 1
  done
)
```

Here `set --` puts the identity and issuer flags into `$@`, so both cosign commands receive them. `cosign verify` covers the signature, and `cosign verify-attestation` covers provenance. Three `Verified` lines mean the release can be deployed by those digests. With fewer, it must not be deployed.